The hold, in async tools on the Claude Messages API, is the period when an application leaves Claude's `wait` call unanswered until a slow tool finishes or a limit passes. Claude's tool-calling response goes into `messages` only after the hold ends, together with the results. An error during the hold then leaves no tool call unanswered in the stored conversation. The Python order is:

```python
late_results = take_finished(limit)  # the hold: your helper waits and collects final results
# build first_results: one result per call in the response, including wait
messages.append({"role": "assistant", "content": response.content})
messages.append({"role": "user", "content": [*first_results, *late_results]})
```